**Q: I'm reading through anthropics/k12-teacher-skills for the first time. My guess is that the science mapping for `lesson.json` controls how the lesson pages are laid out. Correct?**

That's not what it does. In the `k12-lesson-plan-creation` skill, `lesson.json` is the material-source JSON file, and Claude is told to map the science content into it on reaching Step 5 (Output) of the skill's SKILL.md. Every path through the skill writes this mapping into the file, at step 5a. Beyond that, the mapping decides two things: what the content is and which page carries it. It never decides layout. For example, it says that a task has a `teacher` facilitation script and a `student` version, not how either one is arranged on the page.